The reconnect procedure for a Claude Managed Agents session with async tools (beta, header `managed-agents-2026-04-01`) begins by listing the threads and then listing each thread's events from the start. Two shortcuts fail. The latest idle event might omit a call, because a call can wait on the client while the thread is `running`. Resuming from the last event read can miss something too, because an event can become readable later than an event that follows it.